The **Import and export** page in Claude Desktop changes with an administrator's choice in Claude for Government. While the **Export and import between computers** setting is off, which is the default, the page has no **Export** button. Once the setting is on for a member, the button appears, and that member can export a zip file of their data to import on a new computer.